**Success criteria in Claude Code cloud session prompts**

Success criteria are concrete statements of what a finished task looks like, and they belong in the prompt for a Claude Code cloud session, where Claude works on a GitHub repository in the cloud without active supervision. They take the place of vague goals like "improve" or "fix". A rate limiting request can list its criteria this way:

```
Add rate limiting to the /api/search endpoint.

The rate limiter should:
- Allow 100 requests per minute per API key
- Return 429 status when limit exceeded
- Reset limits after 60 seconds
- Track different API keys independently
```